**Redact a Memory Version on Claude Platform on AWS**

On Claude Platform on AWS, the beta Redact a Memory Version endpoint is reached at `aws-external-anthropic.$AWS_REGION.api.aws`. It redacts one entry in a memory's history. The request is signed with AWS SigV4 through curl's `--aws-sigv4` and `--user` options, sends the session token in `x-amz-security-token`, and names the workspace in the `anthropic-workspace-id` header.

```bash
curl https://aws-external-anthropic.$AWS_REGION.api.aws/v1/memory_stores/$MEMORY_STORE_ID/memory_versions/$MEMORY_VERSION_ID/redact \
    -X POST \
    -H 'anthropic-version: 2026-10-21' \
    -H 'anthropic-beta: agent-memory-2026-07-22' \
    --aws-sigv4 "aws:amz:$AWS_REGION:aws-external-anthropic" \
    --user "$AWS_ACCESS_KEY_ID:$AWS_SECRET_ACCESS_KEY" \
    -H "x-amz-security-token: $AWS_SESSION_TOKEN" \
    -H "anthropic-workspace-id: $ANTHROPIC_AWS_WORKSPACE_ID"
```